Jun keeps a calendar reminder to check whether new review documents have arrived, then revises the managers' process and writes the launch message by hand.

A scheduled task in Claude Cowork does that checking. He can ask Claude to set one up or open Scheduled in the sidebar. An example request:

```
Set up a scheduled task for every Monday at 9am: if new cycle files are in People/perf-cycle, refresh /manager-review from those files and draft the kickoff note with instructions for managers.
```

When new cycle files are present, Claude drafts an update to the `/manager-review` skill from the latest framework, plus a kickoff note asking every manager to run the skill.

Because `People/perf-cycle` is a folder on his computer, Jun must keep the computer on and awake with the Claude desktop app open so Claude can access it during the task.